A retailer's product-description generator runs on Claude Models on Google Cloud (Anthropic managed). A colleague who works on Claude Platform has told the developer that only the encrypted data needs a company-owned bucket, and she is drafting her setup plan around that advice.

The advice doesn't carry over. With Enterprise Frontier Safeguards (EFS), in beta, on Claude Models on Google Cloud (Anthropic managed), customer-owned storage is required for Sealed Safety Data and also for Transcripts and Safety Cases. Customer-owned storage means a bucket in the retailer's own cloud account. Sealed Safety Data is prompts, responses, and model reasoning encrypted in Anthropic's format, a Transcript is a readable copy of a prompt and response, and Safety Cases are items her team reviews.

Her colleague's rule holds on Claude Platform, where the bucket is optional for Transcripts and Safety Cases.